**Q: Our deck says "We think the business can expand margins." What does the pitch-agent plugin's style reference say about writing as "we"?**

First-person phrasing is one of the language patterns to avoid, according to the IB Terminology Reference. That file is the wording guide for investment banking (IB) materials in the ib-check-deck skill of the pitch-agent plugin, in Anthropic's GitHub repository anthropics/financial-services. It gives two ways to fix a sentence that opens with "We think...". One is to change the opening to "Management believes...", which would make your line "Management believes the business can expand margins." The other is to recast the sentence in the passive voice.